**My script greps `ant auth status` for `--api-key` and now matches nothing. Did the output change?**

Yes, the labels changed. Earlier releases of the `ant` CLI for Claude Platform printed `--api-key / ANTHROPIC_API_KEY` and `--auth-token / ANTHROPIC_AUTH_TOKEN`. Version 2.0.0 removed those two flags, and it names the credentials by their environment variables alone: `ANTHROPIC_API_KEY` and `ANTHROPIC_AUTH_TOKEN`.

The shorter labels appear in three places: the output of `ant auth status`, the prompt that `ant apply` shows on its first run, and the note about multiple authentication sources. Match on the variable name instead of the flag, and check any script that reads the other two messages as well.